**Upgrade checklist for operators: Claude Code 2.1.321**

People who run a Claude apps gateway, a self-hosted runner or `claude remote-control` should check these items when moving to Claude Code 2.1.321.

- **Do you set a base URL through the gateway's environment?** The gateway's upstreams for Bedrock, Vertex and Foundry now ignore the `ANTHROPIC_*_BASE_URL` variables found there. To point an upstream at another endpoint, set `base_url` on that upstream.

- **Is the gateway on `policy_mode: layered`?** Managed MCP servers now add up over all matching policies, including any policy written with `match: {}`. Expect a gateway that was already layered to serve more after the upgrade, and review which policies match your users.

- **Does any script read the runner's exit code?** An on-demand self-hosted runner that the server refuses because it is not needed now exits 0, where it used to exit 1. The cases are a session that ended, a session that is paused and a work order that was superseded. A script that relied on exit code 1 to spot these refusals needs updating.

- **Will you use the new `--settings <file>` option on `claude remote-control`?** It applies that settings file to every session the command starts. A change to the file blocks new sessions until `claude remote-control` is restarted, so pair each edit with a restart.